`file_id` and `mount_path` are keys of a file entry in the `resources` list that Python code passes to `client.beta.sessions.create` for Claude Managed Agents (beta). `file_id` takes the `id` of a file returned by `client.beta.files.upload`. `mount_path` gives the path at which the file is mounted, for example `"/data.csv"`. A third key, `"type"`, is set to `"file"`.

```python
resources=[{"type": "file", "file_id": file.id, "mount_path": "/data.csv"}]
```